**`allowed_domains` must fit within `allowed_hosts`**

`allowed_hosts` is the host list of a Claude Managed Agents cloud environment with `limited` networking (beta header `managed-agents-2026-04-01`). Every entry in the `allowed_domains` of an enabled `web_search` or `web_fetch` tool must fall within it. Otherwise, creating a session fails with a 400 error, and a session update that adds such an entry fails the same way. Either add the host to `allowed_hosts` or drop the entry from `allowed_domains`.